Devika runs a tea shop, and her online product descriptions are full of formatting. She once copied one into a post by hand, and stray markup appeared in the middle of the caption. She wonders whether the same thing will happen if Claude drafts from her listings.

In Shopify, that description lives in a field called `body_html`. The social-content-engine skill in Anthropic's small-business plugin treats `body_html` as the source for a post's benefit line, the line that says what is good about the product. Its instruction to Claude for this field is to "strip tags, never paste raw HTML". So when Shopify is connected and Claude works on a post about one of Devika's teas, the skill has it remove the HTML tags from the description and then write the benefit line from the remaining text.